At a trade magazine, editors pass drafts back and forth, and Lucia, the product lead for the in-house writing tool, keeps hearing three requests: let several people work on a piece together, show who changed what, and offer help with the writing itself. The tool is a Next.js application.

These requests match premium features of CKEditor 5, the rich-text editor that comes in free (GPL) and premium editions. The CKEditor plugin for Claude supports premium features, including collaborative editing, track changes and AI writing assistance, and it also covers setting the license key for the premium edition. Lucia's developer can ask Claude, using one of the plugin's suggested prompts, "Set up CKEditor with premium features in my Next.js project", and the plugin guides the setup.